`list` and `retrieve` are the two read methods for Claude Tag Bundle credentials in the Python SDK. `list` returns a Bundle's credentials newest first, as a paginated list that a `for` loop pages through on its own, which suits audits and ID lookups. `retrieve` fetches one credential. Both call the Claude Tag API, a beta for Claude Enterprise organizations only.

```python
import anthropic

client = anthropic.Anthropic()

for credential in client.beta.organization.claude_tag.bundles.credentials.list(
    "capp_011CZkZjLP1cWxj5EtMmdgbq"
):
    print(credential.id, credential.display_name)

credential = client.beta.organization.claude_tag.bundles.credentials.retrieve(
    "apc_01SvpyRQK3nN6eH9uhRA7n1q",
    bundle_id="capp_011CZkZjLP1cWxj5EtMmdgbq",
)
```